**Platform team here. We maintain editor and shell setups and would love to know which ones people actually run Claude Code in. Is that tracked?**

The Claude Code Analytics API reports it through two dimensions on every record. `terminal_type` names the terminal or environment where Claude Code ran, with values like `vscode`, `iTerm.app` or `tmux`. Those are examples rather than a full list, so accept other strings too. `is_remote` is `true` when the usage came from remote Claude Code sessions and `false` for local ones.

```json
{ "terminal_type": "vscode", "is_remote": false }
```

This excerpt describes local sessions in the `vscode` environment. Someone who works in two environments on one day gets a record for each, so grouping by `terminal_type` gives you the split.